# Self-test: predict the result of each `multiagent` update

Each exercise starts from a Claude Managed Agents agent (beta) of the `coordinator` type that is being moved to `multiagent_20261001`, a type that Amazon Bedrock does not offer. Subagents are agents that it delegates to, and the advisor is a model that it consults.

**1. The agent has two subagents and an advisor. What must the update contain?**
It needs the whole block in a single update: the new `type`, the callable agents under `subagents.predefined_agents` in the form that they already have, and the advisor with its model.

```json
{
  "multiagent": {
    "type": "multiagent_20261001",
    "subagents": {
      "type": "enabled",
      "predefined_agents": [
        { "type": "agent", "id": "agent_01J8XkN5uT3vHpLqRfWdY2" },
        { "type": "agent", "id": "agent_01HqR2k7vXbZ9mNpL3wYcT" }
      ]
    },
    "advisor": { "type": "enabled", "model": "claude-opus-5-6" }
  }
}
```

**2. You delete the `advisor` entry from that block before sending it. What happens?**
The agent ends up without an advisor. The move replaces the full block, so the setting takes its default, which is disabled.

**3. You delete `predefined_agents` instead.**
The list becomes empty, and the agent loses both subagents.

**4. You delete `predefined_agents` and also set `subagents.inline_agents`, the setting that lets the agent define subagents itself, to `{"type": "disabled"}`.**
The request fails with a 400 error, because it turns off inline agents while naming no agents.

**5. A different agent has only an advisor and must not delegate. What do you send for `subagents`?**
Send `{"type": "disabled"}`.

**6. A week after a successful move, an update omits `predefined_agents`. Are the subagents lost?**
No. The agent has the `multiagent_20261001` type by then, so an omitted setting keeps its stored value.